**Q: My prompts for Claude are kind of rambling, and a coworker keeps telling me there are actual techniques for writing them. Does the Vertex AI course on Claude Academy teach that, or is it all code and setup?**

It has a full module on the subject. In the Claude Academy course "Claude with Google Cloud's Vertex AI", the module "Prompt engineering techniques" starts with a lesson on prompt engineering and then teaches four techniques, each in its own lesson:

- Being clear and direct
- Being specific
- Structuring prompts with XML tags
- Providing examples

The module comes third in the course, after "Prompt evaluation", and it closes with a quiz on prompt engineering techniques.